**Q: I've finished my AI Fluency rubric in the Teaching AI Fluency course. How do I get from a rubric to an actual assignment?**

That step is the first half of the "Assignment Architecture" exercise in Claude Academy's lesson "Designing assignments for AI Fluency." Continue your AI conversation about assessment design and begin by referencing your rubric and the competencies it emphasizes. Next, discuss with the AI what type of assignment or component would best let students demonstrate those competencies. While doing so, consider whether your focus is outcome, process, reflection, or some combination. Finally, explore how the assignment fits within the broader structure of your course before you move on to selecting specific components.